A product lead on a recipe-suggestion app asks how its Claude feature scored. The developer is tempted to send the raw results file, or to paste every case's score into a message.

In the claude-api skill's `/claude-api build-eval` workflow, the thing to hand over is `.claude/hillclimb/<flow>/report.html`, where `<flow>` names the eval. That HTML viewer is where per-case detail lives. The file `results.jsonl` is raw JSON and counts only as an implementation detail.

The handover message is the report's path, or the file opened directly, plus a one-line headline such as "baseline scores X on N cases - every row links to its transcript". A wall of plaintext scores makes the reader less likely to open the viewer, so one or two cases are singled out only when they deserve a look first.